An inventory planner is handed the reorder cases that need a person's judgment, and she needs each one to arrive with a proposed number and an explanation. The escalation template in the notify-templates skill, part of the StockPilot workshop in anthropics/cwc-workshops, covers exactly these cases. Its heading is "Escalation (human review needed)", and its format is four lines:

```
:octagonal_sign: *Review needed* — {{sku}}
Recommended qty: {{qty}} (confidence {{confidence}})
Flags: {{flags_csv}}
Reason: {{reason}}
```

The message opens with the `:octagonal_sign:` emoji code, the words "Review needed" and the SKU in question. Next comes the recommended quantity, with a confidence value in parentheses. The `flags_csv` slot holds the flags as a comma-separated list, and the last line states the reason. As with the skill's other templates, Claude is told to fill the slots from data in hand and append the result to the outbox file.